`skill/templates/CONTRIBUTING-skills.md` is a template file in Anthropic's GitHub repository anthropics/single-agent-loop-kit. It is written for the situation it sums up as "One agent, many teams": several teams contribute skills and tools to a single agent. The file sets out who owns each part of that agent and what has to be true before a new skill or tool ships. It is a starting point to be edited, and it tells its users to adapt the names and paths to their own repo.